A security reviewer asked Kayode Arslan to make sure data engineers and mobile developers get different Claude Code plugins. He searched the settings schema for a key that takes a user or group name and found nothing.

No such key exists: Claude Code's plugin settings have no dedicated option for targeting users or groups. The way to do it is to deliver separate settings to each group, by one of three routes. He can deploy a separate managed settings file or MDM profile to each group's devices, checking which source applies on any device that also has an organization-wide source. He can define one Claude apps gateway policy for each group. Or, if the organization is on an Enterprise plan, he can use server-managed settings and give each group its own configuration in the admin console.